**Why the Dynamic workflow size row is missing from `/config`**

Claude Code's `/config` menu offers a **Dynamic workflow size** choice, and your selection is saved in `~/.claude.json`. The row is hidden whenever a user, project, local, or managed settings file defines the size itself. In that case the settings file's value wins over whatever was chosen in the menu. The key to look for in those files is `workflowSizeGuideline`, which advises Claude on how many agents a dynamic workflow should use.

```json
{
  "workflowSizeGuideline": "small"
}
```